**Test score on my Claude app went from 60% to 68%. 25 test cases, 2 reps each. Real?**

That move sits inside the noise. On a binary pass-rate eval, 25 test cases at 2 reps (two runs per prompt) leave a 95% confidence interval of about ±14 points. Even 50 test cases at 2 reps leave about ±10 points, which is still wider than your 8-point change. Both figures come from the approximation `1/sqrt(n·reps)`, with `n` as the number of test cases. Work out that number for your own set when you choose the train/test split, because it shows what the split can and can't tell you. More test cases or more reps will narrow it.